A broadcast engineer wants captions that follow a continuous live feed with little delay. Having heard that Zoom has a transcription service, he looks for the place to connect his stream.

Zoom AI Services Scribe is the wrong fit. According to the `scribe` skill in the Zoom plugin for Claude, Scribe does not expose a documented real-time streaming API surface. The endpoints that the skill lists are file-based: fast mode transcribes one file synchronously, and batch mode runs asynchronous jobs.

The skill tells Claude to route to the plugin's `rtms` skill, which covers real-time live transcripts and media, when a user asks for any of these:

- actual live stream ingestion
- low-latency continuous media
- server-push media transport

The engineer's request matches the first two. Scribe's browser workaround of uploading short microphone chunks is described as "not a substitute for `rtms`."